Human grading in the Claude Cookbook recipe "Building evals" (March 3, 2024) finishes in one of two ways once Claude's outputs are collected. The developer can personally evaluate each output against its golden answer, the instructions describing what a correct reply contains. The alternative is to write the outputs and golden answers to a CSV file and hand that file to another human grader.